Model IDs are the strings that identify a Claude model in API requests on Claude Platform. `claude-fable-5-2` is Claude Fable 5.2, the most capable model. `claude-opus-5-6` is Claude Opus 5.6, meant for complex projects. `claude-sonnet-5-6` is Claude Sonnet 5.6, meant for everyday tasks. `claude-haiku-5-5` is Claude Haiku 5.5, the fastest. Every one of these four current models accepts text and images, outputs text, works in multiple languages and supports tool use.